**Anatomy of `TraceContext.text_map_propagator.inject(headers)`**

`OpenTelemetry::Trace::Propagation::TraceContext.text_map_propagator.inject(headers)` is one Ruby expression in three parts. `OpenTelemetry::Trace::Propagation::TraceContext` is the starting constant, `text_map_propagator` is called on it, and `inject` receives the request's headers. Its effect is to write the active span's trace context into those headers. It is meant for Claude API requests sent without the Anthropic SDK, through raw HTTP or another client, so that API spans connect to the application's traces.

```ruby
OpenTelemetry::Trace::Propagation::TraceContext.text_map_propagator.inject(headers)
```